**A verdict reply stuffed with debug output**

While tuning a prompt filter for a fitness-app company, a developer began returning the full rule trace in every reply. The server still answers 200, but claude.ai now lists failures.

With Inference hooks (Claude Enterprise only), the AI security server has to return HTTP 200 with a valid verdict of at most 64 KiB, within the timeout you set. Each way of missing that has its own entry in **Recent errors**:

| Server behavior | Error |
| --- | --- |
| No verdict within the timeout | `DlpWebhookTimeoutError` |
| Status other than 200, such as a redirect | `DlpWebhookStatusError` |
| 200, but an invalid verdict or a body over 64 KiB | `DlpWebhookResponseError` |

All three count toward the circuit breaker, which stops enforcement after sustained failures. Move the trace into server logs. In shadow mode, where a deny blocks nothing, no error counts toward the breaker, so reply changes can be tried there.